On his first day at a game studio, Kenji gets a message from a colleague: "Add the same Claude extras we use, here's the name." He works in VS Code and has the name, but not the steps.

The colleague means a plugin, which adds skills, hooks, and Model Context Protocol (MCP) servers to Claude Code. In the Claude Code VS Code extension, installing one takes three actions:

1. Type `/plugins` in the prompt box, the input area at the bottom of the chat panel. This opens the plugins dialog.
2. Find the plugin's row and click **Install**.
3. Select a scope for the installation.

Should Kenji later want to configure or uninstall the plugin, he types `/plugins` again and does it from that same dialog.